To stop noise from passing as progress while a Claude app is tuned against an eval, every score is printed with its interval or the phrase "within noise" alongside it. Visual emphasis is rationed too, so that a movement is coloured or bolded only when it clears noise. These are the noise rules for an extra hillclimb results page, meaning a static HTML page of round-by-round results produced in addition to `report.html`.